# Side by Side: Two Ways to Narrow a `ContentBlock` in Java

A response from the Claude API's Java SDK exposes its output through `content()`, a sequence of `ContentBlock` values. Each block holds one variant, such as thinking (the model's reasoning) or text (the answer). Narrowing means getting at the variant a block holds, and the SDK offers two styles.

**Style A: `Optional` accessors.** `.thinking()` and `.text()` each return an `Optional<T>`, consumed with `.ifPresent(...)` or `.stream().flatMap(...)`.

```java
for (ContentBlock block : client.messages().create(params).content()) {
    block.thinking().ifPresent(t -> System.out.println("[thinking] " + t.thinking()));
    block.text().ifPresent(t -> System.out.println(t.text()));
}
```

One pass over the blocks prints both kinds, and an accessor that does not match the block simply does nothing.

**Style B: check, then unwrap.** A boolean method such as `isThinking()` is paired with an unwrapping method such as `asThinking()`.

```java
if (block.isThinking()) {
    System.out.println(block.asThinking().thinking());
}
```

The check is required for safety, because `asThinking()` throws when the block is some other variant.

| | Style A | Style B |
|---|---|---|
| Methods | `.thinking()`, `.text()` | `isThinking()` / `asThinking()` |
| Wrong variant | empty `Optional` | unwrap throws |

**What neither style fixes.** On Opus 4.7+, Sonnet 5+, Fable 5/5.1/5.2 and Mythos 5/5.1/5.2, thinking display is omitted by default, so the thinking text comes back empty however it is read. The request must opt in when `params` is built:

```java
.thinking(ThinkingConfigAdaptive.builder().display(ThinkingConfigAdaptive.Display.SUMMARIZED).build())
```